**Monthly API credits from a Team plan won't cover what an app charges**

The API credits that arrive each month with a Claude Team, Ultra, or Max plan are among the promotional credits that can't fund requests an app bills to your organization. Credits granted through Anthropic's startup, VC, or partner programs are ineligible too. What does work is credit purchased for your organization in the Claude Console, and if your organization has invoiced billing, the requests are invoiced to it. These terms apply to Linked billing, a beta feature of Claude Platform OAuth.